Room for the answer has to remain after Claude's thinking target is set. In a Messages API request to Claude Sonnet 4.6 (`claude-sonnet-4-6`) with `max_tokens` at 16000 and manual extended thinking on (`type: enabled`), a thinking target of 16000 or more breaks the rule, unless the request uses interleaved thinking. A developer raising the target should check `max_tokens` too. The constrained field is `budget_tokens`, which must stay below `max_tokens`. It exists only in this legacy mode, which yields a 400 error on Claude 4.7 and later models.